**Keeping reasoning readable across detours**

To let Claude Opus 5.6 pick up its earlier reasoning, send the complete history on every request, even while another model handles some turns, and stay with the account (the organization, on the Claude API) in which the conversation started. These habits matter because of how the API treats Claude Opus 5.6's thinking blocks: it removes them from requests to other models and from requests made outside the originating account or a linked one.